An agent at an aerospace parts supplier traces a test failure through hundreds of design documents, simulation logs and revision notes. The job takes many dependent steps, and the reasoning at each one is hard. The team wants the strongest Claude model available and needs a price for the budget request.

That model is Claude Fable 5.2, the most capable model on Claude Platform, built for demanding reasoning and long-horizon agentic work (tasks in which an agent works toward a goal over a long series of steps). Requests select it with the model ID `claude-fable-5-2`. It costs $8 per million input tokens and $40 per million output tokens. At those rates, an investigation that reads 3 million tokens and writes 200,000 costs $24 plus $8, or $32. Organizations that use zero data retention should check the data retention requirements before choosing Claude Fable 5.2.